Upgrading Claude's web search tool from `web_search_20250305` to `web_search_20260209` or `web_search_20260318` changes its default data handling status. The newer versions are not eligible by default for HIPAA readiness, Legacy ZDR or EFS ZDR, where ZDR means zero data retention. The cause is dynamic filtering, which uses code written and run by Claude to trim results and is available with Claude 4.6 and later models and Claude Mythos Preview. A developer can disable that filtering with one property on the tool:

```json
"allowed_callers": ["direct"]
```